Thousands of scanned letters wait in the queue of a local-history archive's description tool. The worker calls the Claude API through a Claude SDK, and its author never wrote error handling because the SDK retries automatically. Now the queue has stopped moving, with every attempt ending in HTTP 429.

The organization has reached its tier's monthly spend cap, the most it can spend on the Claude API in a calendar month. API usage pauses at that point, and retrying does not help: the SDK's automatic retries fail just like manual ones until access resumes.

Access comes back at 00:00 UTC on the first day of the next month. It can come back sooner if the organization requests and gets a higher limit; moving to a higher tier restores access. Until one of those happens, the worker should hold the queue.